A member creates a Claude Sheets artifact in a conversation and wants to pass it on. Colleagues in the same organization can receive it, while public sharing is unavailable. The organization's own key encrypts the sheet, as it does for Whiteboards, Motion, Data, Docs, Slides, Design, and beta design systems content in conversations or the **Artifacts** tab (the retired standalone Claude Design app aside). Both the encryption and the sharing limit follow from customer-managed encryption keys (CMEK) on Claude Enterprise.